# GitHub and GitLab review badges in Claude Code, compared

Claude Code uses one slot in its footer to show the review attached to your current branch. A GitHub pull request appears there as a link such as "PR #446", and a GitLab merge request appears as `MR !N`. Both are clickable, both need the request to be open, and both vanish when it merges or closes. The underline colors overlap but don't carry the same meanings.

| Underline | GitHub pull request | GitLab merge request |
| :- | :- | :- |
| Green | Approved | GitLab reports it as mergeable |
| Yellow | Pending review | Any other open state |
| Red | Changes requested | Not among the listed states |
| Gray | Draft | Draft |

A green GitLab underline therefore reflects mergeability, while a green GitHub underline reflects approval. To open a pull request from its link, use `Cmd+click` on macOS or `Ctrl+click` on Windows and Linux.

The GitLab badge refreshes once a `git push` succeeds in the session, and also after a successful `glab mr` command that modifies the merge request, with `glab mr create` and `glab mr merge` as examples.

Getting the GitLab badge takes three things:

1. Claude Code v2.1.234 or later.
2. A repository remote on your GitLab host, which may be gitlab.com or a self-managed instance.
3. The `glab` CLI available on `PATH` and authenticated with `glab auth login`.

Token environment variables such as `GITLAB_TOKEN` don't replace the login, since Claude Code disregards them for this check. It also searches for `glab` and its login a single time per session, so a restart of Claude Code is needed after you install the CLI or sign in.